**Who fixes errors and who decides commitments**

Sellers remain responsible for deciding every price and commitment offered to a customer, even when Claude prepared the materials. Mistakes in a deck are a different matter, because Claude can be asked to repair them. If a risk flag does not match your view of a deal, for example, go back to the conversation that produced the deck, describe what is wrong, and request a correction there.